# Acceptance tests for a Claude Fable 5.2 migration

This test plan is for a Messages API application that is moving from Claude Fable 5 to `claude-fable-5-2`. Each case states when it applies and what passing means.

**Test A: history integrity.** *Applies when* your code builds the `messages` array. Run a session on `claude-fable-5-2` with `prefix_mismatch_behavior: "drop_block"` and the `thinking-binding-controls-2026-08-01` beta header, recording `input_transformations`. Each `prefix_binding_mismatch` entry marks a `thinking` block whose preceding prompt, tools, or messages changed. *Pass:* every such entry has been fixed.

**Test B: tool input validation.** *Applies when* the organization uses customer-managed encryption keys, where Claude Fable 5.2 supports neither strict tool use nor JSON outputs. Confirm that requests use `tool_choice` `{type: "auto"}` with an explicit instruction naming the tool, and that no tool sets `strict`. Then feed your handler a malformed tool input. *Pass:* your own validation catches it.

**Test C: refusal handling.** *Applies to* every integration. Give the response handler a response whose `stop_reason` is `"refusal"`. *Pass:* the handler recognizes it and reads `stop_details.category`. Record whether the team will adopt `fallbacks: "default"`, a beta option on the Claude API and Claude Models on Google Cloud (Anthropic managed).

**Test D: quality, cost, and latency.** *Applies to* every integration. Repeat the effort sweep, trying different effort levels against your own evals on Claude Fable 5.2. *Pass:* new cost and latency baselines replace the Claude Fable 5 numbers.

**Test E: inherited instructions.** *Applies when* system prompts, skills, or other instructions come across from the old setup. They were designed for earlier models. *Pass:* each has been reviewed for use with Claude Fable 5.2.